For a year-long playground redesign, a parks planner keeps one chat open with a project assistant. The history has been condensed three times, and the developer has a workaround in mind: glue all three summaries together and resend them as one note so that nothing is ambiguous.

Threshold compaction on the Messages API (beta `compact-2026-01-12`) defines the outcome without that step. A long-running conversation can be compacted more than once, and each time the response carries a `compaction` block holding the summary. The last `compaction` block reflects the final state of the prompt: its summary replaces the content before it, which includes the two earlier blocks.

The app can keep appending each response's full content to its message list. To see what earlier context the model still has, the developer reads the newest summary. A block whose `content` is `null` doesn't count, since the API ignores it and compacts nothing.